Donations to a library's annual sale get sorted onto three tables. Volunteers type loose descriptions into a Ruby intake app, Claude names the table, and a growing lookup hash translates answers such as "paperback", "novel" and "film" back into the three real choices.

An enum field, meaning a field limited to a fixed set of values, replaces that hash. Structured outputs on Claude Platform gives Claude a schema for its reply, and in the Ruby SDK an enum is typed as `Anthropic::EnumOf[:a, :b]`, with the allowed values listed between the brackets:

```ruby
class Donation < Anthropic::BaseModel
  required :title, String
  required :table, Anthropic::EnumOf[:book, :dvd, :audiobook]
end
```

The app sends the class with `output_config: { format: Donation }` in `client.messages.create` and reads `message.parsed_output`. Adding a fourth table later means adding one more symbol to the list. Structured outputs is a stable feature whose supported models include Claude Haiku 5.5.